`.SetExtraFields(map[string]any)` comes with a security warning in the Anthropic Go SDK: use it only with trusted data. The method, found on request structs, puts non-conforming fields into the request body. When an extra key matches a struct field's key, the extra value overwrites that field. In this illustration the API specifies an int for `x`, and a float is sent.

```go
p.SetExtraFields(map[string]any{
	"x": 0.01,
})
```